`sandbox.enableWeakerNetworkIsolation` is a Claude Code setting for the sandbox that isolates Bash commands from your filesystem and network. On macOS, it lets `gh`, `gcloud` and `terraform` verify TLS behind a MITM (man-in-the-middle) proxy while they run inside the sandbox. The key can go in any settings file: user (`~/.claude/settings.json`), project (`.claude/settings.json`), local (`.claude/settings.local.json`) or managed.